**Reference: measured gains and costs of four Claude Opus 5.6 adjustments**

Each adjustment below applies to applications that call the Claude API with Claude Opus 5.6. All figures come from Anthropic's testing, and every gain had a price.

| Adjustment | Gain | Price |
| --- | --- | --- |
| System prompt text that tells an agent when to continue and when to check in | Fewer unnecessary check-ins, little cost change | Weaker adherence to some system prompt and tool instructions; slightly higher chance of disrupting another agent's work |
| Reminder, sent as a system message, to make slow commands finish sooner | About 15 percent lower average time, similar quality | Slightly higher cost |
| 1-hour prompt cache duration | About 20–25 percent lower cost on tasks with long commands | More expensive cache writes |
| System prompt text asking for full detail in writing | More complete legal work | Legal and research responses 25–35 percent longer and 15–25 percent costlier |

**Reading the rows.** The check-in text behaved differently across tasks, so run it against your own workload and include tasks where the agent ought to halt.

Delivery matters for the slow-command reminder. Moving its wording into the system prompt shrinks the time saving to about 8 percent.

The cache figure describes tasks with long commands specifically. Since a write to the 1-hour cache costs more, match the duration to how your workload really behaves.

The full-detail text has a clear added expense, and it should not be a default part of your prompt. Use it when Claude Opus 5.6 omits detail that you need.